An engineer writing an internal summary of Claude Sonnet 5.5 might need one citation for safety testing and another for how Anthropic chose to deploy the model. A single document serves for both. Safety evaluations and deployment decisions for this model are the contents of its system card, published at https://www.anthropic.com/document/claude-sonnet-5-5-system-card. That card is specific to Claude Sonnet 5.5, the legacy Sonnet model; the current Sonnet model is Claude Sonnet 5.6.